Hannah manages a lab and keeps a text file on her desktop with her rules for summarizing group meeting notes: which headings to use, how to list action items, what to leave out. Whenever she asks Claude for a summary, she pastes the whole file in first, and on busy days she forgets. What she has improvised is close to a skill. In Claude, a skill is a set of written instructions that Claude opens when a job matches it. If Hannah's rules were written as a skill for meeting summaries, a request to summarize her notes would be the matching job, and Claude would open those instructions for it. The Claude Academy course AI Fluency for Scientists (beta) has learners produce a tested skill that does part of their work the way they would.